A DAO's operations contributor sees many token trades and cross-chain moves and asks where the incoming and outgoing sides should be booked. The tres-erp-rule-suggestions skill in the TRES Finance plugin for Claude Code handles these with clearing rules. A clearing rule applies to tags such as SWAP and BRIDGE and is symmetric: `income_account` and `expense_account` are both set to the same account.

In `rules.json`, the file where the skill writes approved rules, it looks like this:

```json
{
  "name": "Clearing",
  "conditions": {
    "tags": ["SWAP", "BRIDGE", "INTERNAL TRANSFER"]
  },
  "accounts": {
    "income_account": "131",
    "expense_account": "131"
  },
  "is_ignore": false
}
```

Both fields carry `131`. The skill's optional validation step after applying rules checks that clearing accounts have a near-zero net.